Oskar connected several MCP (Model Context Protocol) servers to Claude Code and wants a latency chart per server. His query currently splits names of the form `mcp__<server>__<tool>` on double underscores to dig out the server part.

On Claude Code v2.1.300 or later, that parsing is unnecessary. In Claude Code's OpenTelemetry traces (beta), the `claude_code.tool` span carries the two pieces as separate attributes: `anthropic.mcp.server.name` is the `<server>` part and `gen_ai.tool.name` is the `<tool>` part. A call to a tool named `mcp__tickets__search`, for instance, has `anthropic.mcp.server.name` set to `tickets` and `gen_ai.tool.name` set to `search`. For tools that aren't MCP tools, `gen_ai.tool.name` simply matches `tool_name`. Oskar can group the span's `duration_ms` by `anthropic.mcp.server.name`, provided the machines sending traces run v2.1.300 or newer.